A volunteer running a public library's catalog website pastes source code into prompts so that an agent can update outdated links. The project already lives on GitHub, and she would prefer that the agent simply have it in a folder.

Claude Managed Agents mounts a GitHub repository as a session resource. In the Ruby SDK she passes a `resources` array to `client.beta.sessions.create`, containing a hash of type `"github_repository"`. The `url` names the repository, `mount_path` says where it is mounted, and `authorization_token` carries her GitHub token.

```ruby
session = client.beta.sessions.create(
  agent: agent.id,
  environment_id: environment.id,
  async_tools: {type: "enabled"},
  resources: [
    {
      type: "github_repository",
      url: "https://github.com/org/repo",
      mount_path: "/workspace/repo",
      authorization_token: "ghp_your_github_token"
    }
  ]
)
```

The session needs an agent that already exists. Agents are persistent, so `agent.id` comes from a one-time `client.beta.agents.create` call during setup and is stored for reuse.